The call length limit for MCP servers behind an MCP tunnel in Claude Enterprise is 240 seconds: a tool call can run for up to that long. The figure comes under the size and timeout limits for connectors, and it is one of the limits that an MCP server must fit when Claude reaches it through a tunnel.